**I counted twelve named pieces in the Timebase Atlas plugin besides the Atlas component itself, split eight and four. Did I get that right?**

Yes. On the Claude marketplace, the Timebase Atlas plugin lists a group of eight components named for tasks: `bind-historian-tags`, `build-domain`, `build-library`, `calculate-properties`, `connect`, `explain-model`, `map-instances` and `query-atlas`. A separate group holds four more: `architect`, `builder`, `domain-analyst` and `reviewer`. The first group covers jobs such as connecting Claude Code to an Atlas MCP server, building a domain and querying it. In the second group, `domain-analyst` summarizes source material, `architect` designs, `builder` executes an approved plan and `reviewer` reports findings without changing anything.